The "Is it paying off?" metrics for a Claude Cowork rollout measure value. An organization can track four of them: hours re-allocated per week (self-reported by users), named wins per cohort, workflows now running on Claude, and a cost-to-value comparison. They look beyond "time saved" to whether Claude Cowork is being used for work that matters.